**Is there something faster than diffing request bodies by hand to debug cache misses?**

*I've spent an afternoon logging two Claude API payloads and comparing them line by line. Still can't see why the second one misses.*

Use cache diagnostics. With this feature, the API compares consecutive requests and reports where the prompt prefix diverged, which points you to the part of the prompt that changed.

It automatically handles many of the manual troubleshooting steps for prompt caching, though not necessarily all of them. The manual list includes confirming that cached sections are identical, that calls arrive within the cache lifetime (5 minutes by default), that you meet the minimum token count for your model and platform, and that the breakpoint sits on a block that doesn't change.